**We retired an MCP server, removed its route, and upgraded the MCP tunnel release with `--reuse-values`. Helm reported no error, yet the route is still there. What happened?**

That matches a known hazard of `--reuse-values`: Helm's deep-merge behavior can silently fail to remove deleted routes. For Anthropic's MCP tunnel chart (MCP tunnels on Claude Platform are in research preview), keep one complete `values.yaml` that lists exactly the entries you want under `gateway.config.routes`, and pass that file on every upgrade:

```bash
helm upgrade mcp-tunnel \
  oci://us-docker.pkg.dev/anthropic-public-registry/charts/mcp-tunnel \
  --version 2.1.0 \
  -n mcp-tunnel \
  -f values.yaml
```

Leave `--reuse-values` off, and include `--version` each time so that the upgrade doesn't fetch a newer chart unexpectedly.